Duplicate comments are ruled out when Anthropic's code-review plugin posts a review: each unique issue gets a single inline comment, which must cite and link the issue, such as linking the CLAUDE.md guideline file it mentions. Before anything is sent, Claude drafts a private list of planned comments to make sure it is comfortable with them, and never publishes that list. Posting goes through `mcp__github_inline_comment__create_inline_comment` with `confirmed: true`. These steps run under `/code-review --comment` in anthropics/claude-plugins-official.